**Reload and file methods on the TypeScript `Query` object**

`reloadPlugins()`, `reloadSkills()` and `reloadOutputStyles()` are the reload methods on `Query`, the object returned by `query()` in the TypeScript Agent SDK. `readFile()` and `seedReadState()` are its file methods. `reloadPlugins()` accepts `holdOnCacheImpact` and `addPlugins`. `readFile()` accepts `maxBytes` and an `encoding` of `'utf-8'` or `'base64'`, and it can resolve to `null`.

```typescript
reloadPlugins(options?: {
  holdOnCacheImpact?: boolean;
  addPlugins?: SdkPluginConfig[];
}): Promise<SDKControlReloadPluginsResponse>;
reloadSkills(): Promise<SDKControlReloadSkillsResponse>;
reloadOutputStyles(): Promise<SDKControlReloadOutputStylesResponse>;
readFile(
  path: string,
  options?: { maxBytes?: number; encoding?: 'utf-8' | 'base64' }
): Promise<SDKControlReadFileResponse | null>;
seedReadState(path: string, mtime: number): Promise<void>;
```